**When a tool input fails to parse as JSON**

A JSON parser will reject a `tool_use` `input` that was shortened in a Claude Enterprise local session transcript. The Compliance API ends a capped tool string at a character boundary and adds an in-band notice, which for a tool result looks like `…[truncated; pass tool_result_max_bytes=-1 for the server max]`. There are two ways to cope: skip parsing for shortened inputs, or fetch again with a higher `tool_use_input_max_bytes`, where `-1` requests the server maximum. The flag to check before parsing is the block's `truncated` field.